Priya runs IT for a design agency that uses Claude on an Enterprise plan. Her worry is a Monday morning when the company's identity provider misbehaves and nobody can reach Figma from Claude until she fixes it.

Claude's Enterprise-managed auth, available on Team and Enterprise plans, lets admins provision connector access centrally through a connector's Managed authorization setting instead of having every person authenticate separately. Priya does not have to choose between that and individual sign-in, because Browser sign-in and Managed authorization can be on for the same connector at the same time.

With both on, Claude tries Managed authorization first. If that fails, Claude prompts the user to sign in individually. Her designers therefore aren't locked out of the Figma connector while the identity provider issue gets resolved.